# Onboarding note: our Managed Agents advisor on Claude Platform on AWS

Welcome to the team. Our refactoring agent runs as a Claude Managed Agents session on Claude Platform on AWS, and it has an advisor, which is a second model that it can consult for strategic guidance. Here is what to know before you edit it.

**Where the setting lives.** You won't find an advisor tool definition. The agent's `multiagent` block holds this entry, with `model` set to the advisor model:

```
"advisor": {"type": "enabled", "model": ...}
```

Don't add `max_uses`, `max_tokens` or `caching` to it, because the Managed Agents setting has no such options.

**Where the advice shows up.** The session's primary thread can call on the advisor partway through a turn. To see what the advisor said, read the session's event stream, where advice is delivered as thread events.

**Which models are on our platform.** Claude Platform on AWS lists 15 models for the advisor, and the list is identical for Managed Agents and the Messages API, both in beta:

| Family | Versions |
| --- | --- |
| Claude Haiku | 4.5, 5.5 |
| Claude Sonnet | 4.6, 5, 5.5, 5.6 |
| Claude Opus | 4.6, 4.7, 4.8, 5, 5.5, 5.6 |
| Claude Fable | 5, 5.1, 5.2 |

**Status.** The advisor tool is a beta feature restricted to select models. Besides Claude Platform on AWS, it can be used on the Claude API and on Claude Models on Google Cloud (Anthropic managed), so examples from other teams may come from either of those platforms.